An accessibility issue report on the Claude Code issue tracker (https://github.com/anthropics/claude-code/issues) describes a problem with a screen reader, magnifier or terminal. It should include the operating system, the terminal application, and both the name and the version of the assistive technology. A report from a Windows user might list Windows, Windows Terminal, and NVDA with its version number. The assistive technology also belongs in the issue title.